ZDR (zero data retention) eligibility does not extend to message threads, the Claude Messages API beta that holds a conversation on the server between turns. Other ZDR-eligible features remain unaffected when you use threads. A thread's contents are the conversation, the system prompt and the tools. They sit in memory, encrypted under a server-managed key, and are never written to durable storage. Deletion happens no more than 1 hour after the thread's last use, regardless of the expiry time the API set.